Prior Clinical Experience is part C5 of the Drug Background in Anthropic's clinical-trial-protocol skill (healthcare plugin). It reviews Phase 1 studies: first-in-human work, dose escalation, the MTD (maximum tolerated dose) or RP2D (recommended Phase 2 dose), safety and PK/PD (pharmacokinetics and pharmacodynamics). It adds Phase 2 studies if any exist, with indications, efficacy signals and safety in the target population, any approved indications, and ongoing investigational trials in other indications listed by NCT number.